An amateur astronomy club has a Python script that asks Claude to plan each night's observing list. Its author is tidying the script before handing it over and wonders which lines belong in the part that runs nightly.

With Claude Managed Agents (beta), the runtime path does two things: it loads a stored agent ID and calls `sessions.create()` to start that night's run. Creating the agent, the persisted config of model, system prompt and tools, is setup. It goes in a separate script or behind a guard:

```python
agent_id = load_saved_id()          # the club's own helper
if agent_id is None:
    agent = client.beta.agents.create(...)   # model, system, tools
    agent_id = agent.id
    save(agent.id, agent.version)   # the club's own helper

client.beta.sessions.create(agent=agent_id, ...)  # other arguments omitted
```

An unguarded `agents.create()` at the top of the nightly path would leave an orphaned agent behind and add create latency every night.